**My harness rebuilds `messages` from templates on every request, and the one-turn reminder includes the current time. Claude no longer sees the old reminders, so does it matter if their text gets regenerated?**

It matters. In the Claude Messages API, a turn-scoped system message (`role: "system"` with `clear_at: "next_user_message"`, in beta under the `mid-conversation-system-clear-at-2026-08-21` header) stops rendering once a later user message exists, but it remains part of the conversation history. Store it as first sent and resend it verbatim: no fresh timestamp or token count, no change to when it clears, no removal.

On models with preserved thinking, any such edit makes every later thinking block fail the prefix check, and the request can get a 400 error. Put the current time in a newly appended reminder instead.